**Briefing: How Anthropic's Changelog Presents Claude for Teachers**

*Headline.* The changelog entry on claude.com is titled "Claude for Teachers is free for verified US K-12 educators." Its summary line reads: "Verified teachers get premium Claude capabilities, teaching skills, and curricula mapped to standards in all 50 states."

*Classification.* Anthropic tags the entry with three labels, which place Claude for Teachers within the company's product line:

| Label | Value |
|---|---|
| Product | Claude |
| Feature | Plugins |
| Account type | Individual |

A reader scanning the changelog for updates on Plugins, or for updates that concern Individual accounts, is therefore looking at the categories where this entry belongs.

*Illustration.* The entry pictures the Teachers page of Claude for Teachers. Two cards appear on it, one named "Plan a lesson" and the other named "Build a rubric." Both carry the same option, labeled "Try in chat."

*Substance.* According to Anthropic, an educator who teaches K-12 in the United States and has been verified pays nothing for Claude for Teachers. What that educator gains is premium Claude capabilities, a collection of teaching skills organized as a library, and a link to evidence-based curricula whose standards mapping spans all 50 states.